**Long Claude Code session, lots of skills invoked. What survives when auto-compaction kicks in?**

Auto-compaction summarizes the conversation to free context, and Claude Code carries invoked skills forward within a token budget. After the summary, it re-attaches the most recent invocation of each skill, subject to two limits:

- Each skill keeps its first 5,000 tokens.
- All re-attached skills share a combined budget of 25,000 tokens.

Claude Code fills the shared budget beginning with the skill invoked most recently and works backward. If you invoked many skills in one session, the older ones can be dropped entirely after compaction. A skill longer than 5,000 tokens comes back with only its opening portion.